**One bookmark for the rest of the setup**

The owner of an escape-room venue is building a hint generator between bookings. He works in ten-minute bursts and keeps a messy note of links, one for each task, half of which he no longer recognizes.

After the Marketplace subscription, one address serves as the home base for Claude Models on Google Cloud (Anthropic managed): the Claude page in the Google Cloud console, at https://console.cloud.google.com/agent-platform/claude-platform. On arrival, he selects his project and then selects **Anthropic managed**.

Three jobs can be done from that page:

- Enabling the two required services, `claude.googleapis.com` and `anthropic-managed-claude.cloudpartnerservices.goog`.
- Clicking **Activate**, which begins setup of the Anthropic organization.
- Clicking **Open Claude Console**, the label that the button takes once the organization is active. Among the predefined IAM roles, this needs `roles/claude.admin` on the project.